**Q: I'm parsing plugin marketplace validation reports. How are errors and warnings shaped?**

In the report from the Plugins API's Validate Plugin Marketplace Repository endpoint (Claude Enterprise organizations without HIPAA readiness enabled), the two lists differ. A `plugin_errors` entry carries `name`, `error` and `error_code`. A `plugin_warnings` entry carries `name` plus a nested `warnings` list whose items have `error_code` and `message`.

```json
{
  "manifest_error_code": "marketplace_sync_manifest_not_found",
  "plugin_errors": [
    {"error": "error", "error_code": "marketplace_sync_plugin_missing_manifest", "name": "name"}
  ],
  "plugin_warnings": [
    {"name": "name", "warnings": [
      {"error_code": "marketplace_sync_zipball_symlink_dangling", "message": "message"}
    ]}
  ]
}
```

This excerpt shows one example code per kind: `marketplace_sync_manifest_not_found` for a manifest error, `marketplace_sync_plugin_missing_manifest` for a plugin error, and `marketplace_sync_zipball_symlink_dangling` for a warning.